Comparing reach, engagement and follower growth across several social channels is the reason a user would link accounts to this Claude connector. Once a person's Google Business Profile, Threads, LinkedIn, YouTube, TikTok, Facebook and Instagram accounts are connected, those measures can be set side by side. The connector is Windsor.ai for Social Media, which its listing presents as a focused workspace for organic social.